**Q: I assumed every sandbox pod needs `ANTHROPIC_ENVIRONMENT_KEY` mounted so the agent can talk to the API. How do I inject it with cma-dispatcher?**

You don't inject it. In a `cma-dispatcher` deployment for Claude Managed Agents on Kubernetes, the dispatcher is the only component that ever holds the environment key, which it uses to poll the environment's work queue. A sandbox pod receives the work item's secret payload from the dispatcher, and that payload embeds a token scoped to the session. The pod's `worker` container also holds nothing that the dispatcher accepts as a credential. Set `ANTHROPIC_ENVIRONMENT_KEY` in the dispatcher's own environment, which comes from one Kubernetes Secret, and keep it out of the sandbox pods.